**Q: Hi! I'm new to administering Claude Desktop on 3P. Our people keep starting Code sessions on a model we'd rather not have as the starting choice. Where does the default come from, and can I change it?**

It comes from the order of the `inferenceModels` configuration key. Claude Desktop on 3P fills the model picker in Code sessions from that key, and whichever entry is listed first becomes the default for new Code sessions. To change the starting model, move the one you prefer to the top of the list. `inferenceModels` is an always-applied key, meaning the app passes it directly to the Claude Code process on every Code session, so a user's own Claude Code settings or a separately deployed `managed-settings.json` can't override it.